One chapter outline on a self-publishing platform ends halfway through a heading, although the bulk job marked that request as a success. The Rust code saved the text of every successful line without looking further.

In the Message Batches API, a `MessageBatchResult::Succeeded` result can still hold a message that was refused or cut off. The Anthropic Rust SDK reports why the message ended in `result.message.stop_reason`. The code should read `result.message.text()` when that value is `Some(StopReason::EndTurn)` and treat any other stop reason separately.

```rust
match line.result {
    MessageBatchResult::Succeeded(result) => match &result.message.stop_reason {
        Some(StopReason::EndTurn) => println!("[{id}] {}", result.message.text()),
        other => eprintln!("[{id}] Stopped: {other:?}"), // such as refused or cut off
    },
    other => eprintln!("[{id}] {}", other.kind()),
}
```

Here `id` is the line's `custom_id`, and `StopReason` is imported from `anthropic::types::messages`. Outlines that stopped for another reason are logged and kept away from authors.